A name like "better prompt" says more about a version of a Claude app than `v1` does, but it cannot go into the directory name. The claude-api skill's eval report builder silently ignores any variant directory that is not called `baseline` or `v<N>`. The readable wording has a home of its own: the report draws each non-baseline variant's one-line description from a file inside the directory. Headings in that file are skipped, and the first remaining line is used. The file is `change.md`.